Plugins in the Claude Marketplace connect a team's apps, data and tools to Claude. They make up the "Add plugins" part of the marketplace, which invites teams to add the apps, data and tools they use every day. Examples include the Google Drive, Slack, Notion and Figma plugins, each of which links Claude to the product it is named after.